`CLAUDE_CODE_MAX_OUTPUT_TOKENS` was the setting that Claude Code 2.1.329 advised for users behind a gateway whose model takes fewer output tokens, to be set to the limit named in a `max_tokens` error. The advice came because 2.1.329 removed the automatic retry at that limit, a retry that 2.1.326 had introduced. The removal lasted one release: version 2.1.330 reverted it.